**Explicit instructions for a single blocked call**

An explicit instruction is the narrowest fix for a policy denial in Claude Code auto mode, the mode where a classifier decides on tool calls without routine prompts. It applies to that call only. Tell Claude to perform the action, and name both the action and its target, for example "overwrite `data/seed.json`". Use it after you have read the blocked call and confirmed it is what you meant Claude to do.